**Questions and answers on feeds, stock and email in Windsor.ai for E-commerce**

*What can a user ask Claude once the Windsor.ai for E-commerce plugin is set up?*
By the account of its listing, the topics include Klaviyo revenue, Google Merchant Center product issues and Amazon sales by ASIN, which is Amazon's product identifier. General store questions are covered as well: stock, top products, sales, orders and average order value.

*How does a user find disapproved products in Google Merchant Center?*
The `/merchant-center-issues` command lists Merchant Center products with errors or disapprovals. It groups them by issue and gives the fix for each.

*Does the plugin show how products perform in Shopping results?*
Its `google-merchant-center` skill does. The skill covers the Merchant Center product feed and Shopping results such as clicks, impressions and CTR (click-through rate) by product. It updates Merchant Center products in addition to analyzing them.

*Which command warns about stock?*
That is `/low-stock`. It shows the products running low and states the days of stock left for them, a figure based on the current sales rate.

*What does the plugin do with Klaviyo?*
The `klaviyo` skill analyzes email and SMS performance and manages flows. A user can ask it about Klaviyo campaigns, flows and lists, or about metrics that include opens, clicks, conversions and revenue.